**The user ID goes in but never shows up**

A real-estate listing tool written in TypeScript attaches an agent's ID to each Claude call as a `user.id` baggage entry. Baggage means key-value pairs in the W3C `baggage` header. The API spans, which are the Claude API's trace records, come back without `user.id`.

Four checks cover this symptom when using OpenTelemetry with the Anthropic SDK:

- Register the W3C baggage propagator with OpenTelemetry, since the SDK writes headers through the application's propagator. C# is the one exception and does not need this step.
- In TypeScript, register a context manager as well.
- Confirm that the ID has no email address in it, because the API drops such values.
- Find out whether the organization has a HIPAA or FERPA data-handling restriction with Anthropic. In that case the API does not set `user.id`.

For this TypeScript tool, both registrations are required.